**Our service swaps between several Claude models. Can the "fast path" for trivial requests simply switch reasoning off everywhere?**

Don't count on it. Only a few Claude models allow thinking to be turned off. On the Messages API the setting is `thinking: {"type": "disabled"}`, and it works only on models that accept that value, so a multi-model service can't assume it's available.

Lowering effort is the better first move, even on a model that does accept `"disabled"`. Effort controls how readily and how deeply Claude thinks, and reducing it is the intended response when routine requests are too slow or too expensive. Try that on your fast path first, and consider disabling thinking only if the model supports it and lower effort isn't enough.